**Claude Corps Cohort 2 intake interview: what were the dates?**

The revised intake interview for Claude Corps Cohort 2 host organizations was scheduled to open on October 12 and to be due on October 23. Intake is the October starting point of the Cohort 2 timeline, which continues to Basecamp and the fellow's start in late February 2027. The webinar "Claude Corps Cohort 2: How to Become a Host Organization", from Anthropic, CodePath and Social Finance, addresses three questions about the interview: who should complete it, what it covers, and how to prepare before it opens.